**`"downsize"`, the default value of `oversized_image`**

`"downsize"` keeps Claude's automatic resizing for an image block in a Messages request, and it applies whenever the `transformations` field is omitted. The alternative, `"error"`, rejects an image that would be resized. Every image block carries its own setting and is checked against that setting only. A logo can therefore stay on `"downsize"` in the same request as a screenshot, meant for clicking, that uses `"error"`.

```json
"transformations": { "oversized_image": "downsize" }
```